A finance partner added up seven daily "people using this plugin" figures and got 210. The one-week query that her engineer ran shows 48, and she suspects a bug.

Her sum counts a daily user seven times. The engineer used range-rollup mode of the Claude API endpoint `GET /v1/organizations/analytics/plugins`, which `starting_date` enables and which aggregates each row over the whole range. In that mode, addable counters are summed across days, but a distinct count is never summed where summing could double-count.

A distinct field's range value takes one of four forms, and the field's own description says which. It is recomputed exactly over the window, approximate with typical error under 2%, null, or an exact per-day sum for creation-event counts, whose per-day values cannot overlap. `distinct_user_count` and `install_count` are recomputed as exact distinct counts over the window, so 48 is the figure to report.